**Q: Two things bother me about Claude's advisor tool: long advice costs money, and advice that stops mid-sentence is useless. What controls exist, and how do I pick?**

The advisor tool (beta, header `advisor-tool-2026-03-01`) lets a faster executor model consult a stronger advisor model. In the Messages API, you can shorten the advice in two ways. One is a prompt line that asks the advisor to be brief; it steers length without risking a cut partway through a thought, but the advisor may exceed it. The other is `max_tokens` on the advisor tool definition, a hard ceiling.

Pick `max_tokens` if cost or latency needs a guaranteed bound. If you mainly want a lean toward brevity, use the prompt request, or combine the two.